The chart is done, and a housing nonprofit's executive director understands all three budget futures. What she lacks is something to say out loud. Her rehearsal keeps turning into a recital of dollar figures that she knows the board will tune out.

After Claude has drawn the budget scenarios in chat, she can ask it for board-ready talking points, one sentence per scenario that states the real tradeoff rather than the numbers:

```
For each of the three scenarios, write me the one sentence I'd say to the board. The real tradeoff, not the numbers.
```

The bars show the shape of each future, while a board needs a sentence, and Claude translates each scenario into what she would actually say when the call begins.